**Q: We show a status line above the message box in Claude Desktop, but our fleet mixes Windows, Mac and Linux. Can each platform run its own program? I'd love to push this out today.**

**A:** Yes, but check versions before you push. Claude Desktop v4.16336.0 (2026-11-03) added `platformOverrides` to `sessionStatusLine`, the third-party (3P) setting that shows one line of text printed by a program that the app runs. With `platformOverrides`, a different status line program runs on Windows, macOS or Linux. An older version doesn't just skip the new key: it rejects the whole `sessionStatusLine` setting and shows no status line. Add `platformOverrides` only after all devices are updated.